Authenticating the initialization of an MCP tunnel on Claude Platform (research preview) takes a federation rule ID in `ANTHROPIC_FEDERATION_RULE_ID`, an organization ID in `ANTHROPIC_ORGANIZATION_ID`, and an identity token. The token comes from exactly one variable, either `ANTHROPIC_IDENTITY_TOKEN` or `ANTHROPIC_IDENTITY_TOKEN_FILE`. A workspace ID in `ANTHROPIC_WORKSPACE_ID` may be added but is optional. These are the Workload Identity Federation inputs that the `setup init` command reads.